Sellers on a used-bicycle marketplace upload the manufacturer's spec sheet, and the developer wants frame material and wheel size filled in automatically, each with proof of where it came from.

The citations feature of the Claude API supplies that proof, but it cannot be combined with structured outputs. The way to get a citation for each value is to enable citations on the document, have Claude answer with one line per field, and build the structured record in code. A prompt sent next to the document block can read:

```text
Extract these fields from the document: frame_material, wheel_size.
Answer with one line per field in the form "field: value", and cite the document for each line. After the colon, write only the value, with no explanation or quotation.
```

The app then parses the lines and confirms that each field has a value and a citation, since the API guarantees neither.